**Comparison: two routes into an app with a Claude account**

Signing in to other apps with Claude is a beta feature that some apps offer, and it needs a Claude account, which can be created at the login prompt. A user can start on the app's site or inside Claude.

**From the app's site.** The user clicks "Sign in with Claude" or "Continue with Claude" and logs in to Claude if asked. The approval page shows an email address at the bottom, with "Switch account" for choosing another. After the user reviews the request and clicks "Authorize," the app may have sign-up steps of its own.

**From Claude.** Apps marked "No account needed," in the list of connectable apps or in chat suggestions, allow sign-up during connection, on the web and in Claude Desktop but not in Claude Mobile or on Enterprise plans. The user clicks "Connect" or "Connect to Claude," picks "Continue with Claude," reviews, clicks "Authorize," finishes sign-up, and allows Claude access on the app's permission page. Of these two approvals, the first identifies the user and the second lets Claude work in the app account.

**Who handles failures.** Claude support covers the Claude login and approval page, so "Authorization failed" or "Couldn't verify your browser" goes there if it persists after one restart from the app. The app's team covers account, data and billing matters with the app. It is also the contact for "(App) is in testing," where only test users get in, and for "Can't sign in to (app)," where the app limits sign-ins and switching accounts is an alternative. "This link has expired or was already used" and "Invalid OAuth request" call for starting over from the app.